**Q: Does Anthropic publish the instructions it gives Sonnet 5 in the Claude app? I assumed those were secret.**

They are public. Anthropic publishes the system prompt that Claude Sonnet 5 uses on claude.ai and in the Claude apps as part of the Claude Platform release notes. A system prompt is the set of standing instructions a model receives ahead of the conversation. You can read the Claude Sonnet 5 version here:

https://platform.claude.com/docs/en/release-notes/system-prompts/claude-sonnet-5

Keep its scope in mind: the text at that address is the prompt for claude.ai and the Claude apps, and it belongs to Claude Sonnet 5 specifically (`claude-sonnet-5` on the Claude API). Claude Sonnet 5 is a legacy model, and Claude Sonnet 5.6 is the current Sonnet model, so check which version you are actually researching.